**Case study: cutting the bill for a product catalog pipeline on Claude Opus 4.8**

An online retailer sends two kinds of jobs to Claude Opus 4.8 through the Claude API. One rewrites supplier blurbs into house style. The other compares competing supplier offers and recommends a purchase. Both run at `high` effort, and finance wants lower spend.

The relevant control is the effort parameter. Its five levels on Claude Opus 4.8 are `low`, `medium`, `high`, `xhigh` and `max`, and moving down the list of capability buys faster responses, lower cost and fewer tokens.

**The rewriting job moves to `medium`.** That level is intended for cost-sensitive use cases willing to give up some intelligence to reduce token usage. The team also considers a side effect. Claude Opus 4.8 follows effort levels strictly, especially the lower ones, and at `medium` or `low` it confines itself to what was asked without extending beyond the request. For a rewrite this is welcome, since it helps both latency and cost. Anything the team wants in the output has to be part of the request.

**The comparison job stays at `high`.** A weak recommendation costs the retailer money, so the work is intelligence-sensitive. For most use cases of that kind, `high` is the minimum on Claude Opus 4.8, and it already balances token usage with intelligence.

**A rule for later.** Some rewrites, such as dense technical specification sheets, may prove hard. If those show under-thinking at `medium`, the first response is to raise effort for them. Prompting directly for more careful thought is the option for finer control.